**`BetaAllowedInferenceGeo`**

`BetaAllowedInferenceGeo` is a type in the beta Workspaces API, which is part of the Claude platform's organization API. It is a string type with two values, `"global"` and `"us"`, both written in lowercase. A value of this type is one or the other, and the definition lists no third option.

```
BetaAllowedInferenceGeo = "global" or "us"
```